Three edits besides the model ID convert a forced `get_weather` call into a valid Claude Opus 5.6 request in the Python SDK. The user message asks for the tool by name, tools gain `"strict": True`, and `{"type": "tool", "name": "get_weather"}` gives way to `auto`.

```python
client.messages.create(
    model="claude-opus-5-6",
    max_tokens=1024,
    tools=[{**tool, "strict": True} for tool in tools],
    tool_choice={"type": "auto"},
    messages=[{"role": "user", "content": "What is the weather in Paris? Use the get_weather tool."}],
)
```

Applying strictness everywhere is a shortcut of this sample; only custom tools with an `input_schema` inside the JSON Schema limitations should get it. The resulting pattern is `auto` tool choice with strict tool use.